**Facilitators of the MCP Authorization Interest Group**

The Model Context Protocol (MCP) Authorization Interest Group is led by three facilitators, each listed with an initial term. They are Aaron Parecki of Okta (GitHub `@aaronpk`), Darin McAdams of Amazon (`@D-McAdams`) and Paul Carleton of Anthropic (`@pcarleton`). Facilitators open the agenda thread in the `#auth-ig` Discord channel before each call, agree the agenda and assign time slots.